When a team is offline, critical exposure management tasks can still be carried out if autonomous routines were set up to execute them. A Claude Marketplace listing describes this as staying ahead of threats and files it under the heading of always-on risk reduction. The product in which users set these routines is Tenable Hexa AI, the agentic AI engine of the Tenable One Exposure Management Platform.